A catering company owner in Massachusetts heard that Anthropic had held free workshops in places like Baltimore and Indianapolis, none of them close to her. She asks whether more were planned.

In its September 10, 2026 article "What 1,000 small business owners taught us about AI," Anthropic announced part two of the Claude SMB Tour. The first part had taken half-day workshops, pairing AI fluency training with a hands-on Claude Cowork session, to ten U.S. cities. Lina Ochman, Anthropic's Head of U.S. SMB, wrote that part two would kick off that fall with an all-new slate of cities, starting with Boston on September 16. She said the team would collect more feedback and learnings from small businesses and entrepreneurs to improve the product. Boston was the only city named, and readers were told to stay tuned for more details.